The deal-sourcing skill in the private-equity plugin of Anthropic's anthropics/financial-services repository follows a 3-step sourcing pipeline. Step 1 is Discover Companies, which produces a shortlist of potential targets. Step 2 is CRM Check, which looks for prior contact with each company or founder. Step 3 is Draft Founder Outreach, which produces personalized cold emails to founders or CEOs.